# Worked Example: Checking a Reorg Against the org-planning Skill

Suppose a department head who uses the human-resources plugin from Anthropic's knowledge-work-plugins repository writes, "We're considering a reorg, and I need to know who should we hire next." The department and its figures here are hypothetical. Both "reorg" and "who should we hire next" are trigger phrases for the plugin's org-planning skill, alongside "org planning", "headcount plan" and "team structure". The skill also applies whenever a user is thinking about team size, reporting structure or organizational design.

**Span of control.** This metric counts a manager's direct reports. The skill treats 5-8 as healthy and regards fewer than 3 or more than 12 as a warning sign. Manager A has 14 reports and Manager B has 2, so both trip the warning. Manager C, with 6, is in the healthy range.

**Team size.** The skill's healthy range is 5-9 people. A team of 15 is over 12, which the skill labels hard to manage. A team of 3 is under 4, which it labels lonely. A team of 7 is healthy by this measure.

**Deliverables.** For planning work like this, the skill tells Claude to produce text-based org charts, headcount plans with cost modeling and sequenced hiring roadmaps. It also asks Claude to flag structural issues such as single points of failure or excessive management overhead.